**Design note: a C# tool that compares reasoning on Opus 4.8, Claude Opus 5 and Claude Opus 5.6**

Our console tool sends one prompt to three Claude models through the Anthropic C# SDK and shows each model's thinking next to its answer. Four decisions shape it.

*Thinking is always requested explicitly.* An absent `Thinking` property means no thinking on Opus 4.8 (and Opus 4.7), yet it means adaptive thinking on Claude Opus 5. Adaptive thinking is the mode where Claude sets the timing and amount of its own reasoning. Sending the configuration every time removes the difference.

*Summaries are opted into.* All three models fall under Opus 4.7+, where thinking text is empty by default, as it also is on Sonnet 5+, Fable 5/5.1/5.2 and Mythos 5/5.1/5.2. Every request carries:

```csharp
Thinking = new ThinkingConfigAdaptive { Display = Display.Summarized },
```

*Effort is recorded with each result.* `OutputConfig.Effort` governs thinking depth on Claude Opus 5.6, as on Claude Sonnet 5.6 and Claude Opus 5.5, and starts at `medium` there. Claude Opus 5 starts at `high`, so default runs are not like for like. A no-thinking baseline on Claude Opus 5 uses `ThinkingConfigDisabled` at `high` or below, since `xhigh` and `max` would return a 400.

*Blocks are split with LINQ.* `ContentBlock` wraps one of several variants, and `.Value` exposes it:

```csharp
var thoughts = response.Content.Select(b => b.Value).OfType<ThinkingBlock>();
var answers = response.Content.Select(b => b.Value).OfType<TextBlock>();
```

Two lists suit a two-column display. A single ordered pass could instead call `block.TryPickThinking(out ThinkingBlock? t)` and `block.TryPickText(out TextBlock? text)`, reading `t.Thinking` and `text.Text`, and it would meet the thinking blocks before the text.